A refusal that arrives with no credit token may trace back to the original request: if it was sent without the right beta, the refusal carries no token, and adding the beta only at retry time is too late. To keep the cheaper retry on another model available, a Claude Platform application includes `fallback-credit-2026-07-01`, the beta header for fallback credit, on each request where a refusal is possible.